Mei maintains an offboarding job for a consulting firm on Claude Enterprise. When a team is dissolved, the job deletes its install rules for company add-ons. One night a deletion got a `503`, the job tried again, received a `404`, and paged her with a failure.

The page was a false alarm. With the Remove Plugin Installation Setting endpoint of the Claude Plugins API (`DELETE /v1/organizations/plugins/{plugin_id}/installation_settings/{target}`), a `503` with `x-should-retry: true` can occur when several installation-setting writes for the same Plugin arrive at the same time. The client should wait a second or two and send the removal again. A `404` on that repeated request means the setting is already gone, which is the result the job wanted.

Mei can treat a `404` on the repeat as done, and send each Plugin's installation-setting writes one at a time.